Daniel has just joined a weather-forecasting startup and is writing onboarding notes. He wants to record exactly what Claude can call when a teammate asks about a particular pipeline execution in Dagster+ or asks to start a new one.

The Dagster+ MCP plugin in the Claude marketplace has five tools that concern runs and launching work. Three of them fetch information about runs, and two of them launch runs:

```
get_run
get_run_logs
get_run_alert_notifications
launch_asset_run
launch_job_run
```

The `get_` tools belong to the plugin's investigative side, where run logs help users trace failures. The two `launch_` tools, `launch_asset_run` and `launch_job_run`, belong to its action side, since Dagster+ MCP lets users materialize assets and launch or rerun work directly from the conversation. Daniel copies all five names into his notes.